**Why a startup version limit may do nothing**

If a Claude Code version floor or ceiling has no effect and no warning appeared, check where it was written. User, project and local settings files don't count: `requiredMinimumVersion` and `requiredMaximumVersion` are honored only in the managed settings an organization deploys, on Claude Code v2.1.163 or later. Check the value as well, since it must be a three-part version string like `"2.1.285"` or `"2.1.345"` and invalid versions are ignored. Until the keys are set, Claude Code enforces neither a floor nor a ceiling.